Questions about a WooCommerce shop, such as its orders, products, customers, sales, inventory or coupons, fall to a dedicated part of the Wordpress MCP plugin on the Claude marketplace. A user asking about WooCommerce itself, their store or ecommerce is also meant to be served by it, according to the plugin's listing. Store management happens through the WordPress MCP Adapter, and the component responsible is `wp-woocommerce`.